A video rendering service built in Go gives Claude several tools through the SDK's automatic loop. The team now wants its render step set up as one of the Claude API's async tools, and a developer is searching for the setting that lets the existing loop accept it.

The Go SDK's tool runner (`BetaToolRunner`, beta), created with `client.Beta.Messages.NewToolRunner`, doesn't support async tools. They need a manual loop, meaning one in which the application's own code drives the conversation. One more detail affects the design: the standard manual loop, which defines tools with `ToolParam`, checks `StopReason`, executes tools and feeds `tool_result` blocks back, is not the template to copy. Async tools have their own loop pattern, and the render feature should be built on that pattern.